**Q: The draft from ip-legal's cease-desist skill has `[CITE:___]` tags in it. I'm treating those as unchecked until someone verifies them. Is that the intent?**

Yes. The cease-desist skill in the IP Counsel plugin of Anthropic's claude-for-legal repository states that every `[CITE:___]` placeholder is unverified until a citator run. The skill also says source attribution tags stay on the draft. The plugin's README explains the purpose of such tags: citations are tagged by source so that you know which ones came from a research tool and which ones need checking, and every output is a draft for attorney review.